Between drafting a menu and ordering ingredients, a meal-kit company's agent waits for a chef to approve. The developer wrapped the whole job in a stopwatch timer, saw forty minutes, and now expects to pay for forty minutes of running time.

Claude Managed Agents (beta) prices a session's runtime cost on a different number: `active_seconds` inside the session object's `usage` field. It is the cumulative time during which the session had at least one thread running.

```json
{
  "status": "idle",
  "usage": {
    "active_seconds": 342.5
  }
}
```

Here the priced duration is 342.5 seconds, whatever the stopwatch showed, because a stretch in which no thread is running does not add to it. When several threads run concurrently, their overlapping activity is counted once. Drop the timer, fetch the session after it goes idle, and read `usage.active_seconds`.